**client.beta.organization**

`client.beta.organization` is where the Admin API, in beta, is found in Anthropic's SDKs for Python, TypeScript, C#, Go, Java, PHP, and Ruby:

```
client.beta.organization
```

The Admin API handles organization management. With these SDKs, or with the ant CLI, a user can manage an organization instead of writing raw requests or working by hand in the Claude Console. Anthropic announced this on Aug 26, 2026.